`anthropic.MessageBatchSucceededResult` is the Anthropic Go SDK type for a request that completed successfully in the Claude Message Batches API. Its `Message` field holds the response. The text is found by ranging over `Message.Content`, asserting each block's `AsAny()` value to `anthropic.TextBlock`, and reading `.Text`. Here `result` is one item from the batch's results stream.

```go
switch r := result.Result.AsAny().(type) {
case anthropic.MessageBatchSucceededResult:
    for _, block := range r.Message.Content {
        if text, ok := block.AsAny().(anthropic.TextBlock); ok {
            fmt.Printf("[%s] %s\n", result.CustomID, text.Text)
        }
    }
}
```